Next to the model name looks like a natural spot for a beta name, but the Claude Java SDK expects it two builders further out. In a Message Batch (Messages API requests submitted together and processed asynchronously), the model sits in `BatchCreateParams.Request.Params`, while the beta is declared on the builder that collects requests through `.addRequest(...)`. That builder is the outer `BatchCreateParams.builder()`, imported from `com.anthropic.models.beta.messages.batches`, and the method is `.addBeta(...)`.

```java
client.beta().messages().batches().create(BatchCreateParams.builder()
    .addBeta(betaName)
    .addRequest(firstRequest)
    .addRequest(secondRequest)
    .build());
```